**Q: Egress gateway in self-hosted Claude Managed Agents: where does it connect, and what does it send?**

The egress gateway is a component you may choose to run. When you do, it connects to the hosts that you list for it, and it sends those hosts the credential values you've stored for them. Account for it separately when you map outbound traffic, because the server's own set of destinations (inference provider, database, allowed MCP servers, and so on) covers only the server. In practice, review the gateway's host list together with the credentials stored for each host, since those values are what each listed host receives.